An agronomist has gathered leaf photos from several farms to train a crop disease detector. She suspects that some pictures are repeats, that healthy leaves far outnumber diseased ones, and that a few labels are wrong. The collection also hasn't been divided for training and testing.

The FiftyOne plugin in the Claude plugin marketplace addresses these worries with an 8-phase dataset curation pipeline, one of its core data skills. The pipeline covers quality checks, duplicate removal, class balance analysis, annotation audits and train/val/test splitting. Her repeats fall under duplicate removal, the lopsided categories under class balance analysis, the doubtful labels under annotation audits, and the undivided collection under splitting. With the FiftyOne MCP Server (`fiftyone-mcp`) running, as dataset operations require, she can use the example prompt "Curate my dataset for training". FiftyOne is the open-source platform by Voxel51.